Marco owns a bakery and has one row of revenue per day. He wants two extra columns: the amount earned so far up to each day, and a smoother line that evens out weekend spikes across a week.

Both come from window functions with a frame, the range of rows that each calculation covers. The `sql-queries` skill in Anthropic's data plugin writes them like this:

```sql
SUM(revenue) OVER (ORDER BY date_col ROWS BETWEEN UNBOUNDED PRECEDING AND CURRENT ROW) as running_total
AVG(revenue) OVER (ORDER BY date_col ROWS BETWEEN 6 PRECEDING AND CURRENT ROW) as moving_avg_7d
```

The running total sums from the first row, `UNBOUNDED PRECEDING`, through the current one. The 7-day moving average uses `6 PRECEDING` because six earlier rows plus the current row make seven. With Marco's one row per day, those seven rows are seven days.